**Worked example: reviewing an upgrade for unattended Claude Code jobs**

An engineer runs long Claude Code jobs through `claude -p` and also operates a self-hosted runner. She is moving from 2.1.348 to 2.1.351 and reads the changelog for anything that affects work nobody is watching.

**Step 1: narrow the reading.** The entries for 2.1.350 and 2.1.351 each say only "Bug fixes and reliability improvements". The itemized changes she has to review are under 2.1.349.

**Step 2: consider a job that outlasts two hours.** A background command has a two-hour limit. As of 2.1.349, in cloud, `-p` and Agent SDK sessions, Claude can keep waiting for a long job or resume it when that limit is reached. Her `-p` sessions qualify.

**Step 3: consider low memory.** If a background command is stopped because memory runs low, Claude can now restart it to go on waiting for something or to resume a job.

**Step 4: check the runner.** She uses `--release-idle-session-min`. In 2.1.349 the option also releases a session that waits at a nested subagent's permission prompt, so she follows the changelog's advice and saves uncommitted changes in a `post-session` hook.

**Step 5: decide on web search.** Some of her jobs search the web. The release added `CLAUDE_CODE_WEB_SEARCH_MODEL`, which chooses the model that runs the searches and summarizes their results, so she can set it if she wants a particular model for that work.